**MCP warnings reported by `claude plugin validate`**

The MCP checks of `claude plugin validate`, available in Claude Code v2.1.281 or later, include warnings as well as errors for the MCP server entries a plugin declares. A warning is raised for an `http://` or `ws://` URL that points to a non-loopback host, meaning a host other than the local machine's own loopback address. A header value that looks like a literal credential also produces a warning.